**Worked example: limiting a staging workspace's monthly spend on Claude Platform on AWS**

Priya administers a Claude Platform on AWS organization and wants load tests in a staging workspace to stop at a monthly amount she chooses. The Admin role in the Claude Console can set monthly spend limits below the usage tier's spend cap, expressed in US dollars at list prices.

She opens `platform.claude.com/spending/spend-limits`. A limit requires at least one email recipient, so she deals with that first. Notifying all admins as a group is not possible, since role-based recipients aren't available on Claude Platform on AWS. Two options remain. An address in **Email recipients** under **Organization limit** satisfies the requirement for both organization and workspace limits. A recipient under **Workspace limits** is sufficient for a workspace limit alone. She picks the second and enters the test team's address.

Under **Workspace limits**, she selects the staging workspace from the dropdown menu and clicks **Set limit** next to **Monthly spend limit**. The same spot offers **Adjust limit** for changing it. An organization-wide limit is set the same way under **Organization limit**.

Late in the month the limit is reached, and requests begin failing with HTTP 400. The test team's address and the AWS Marketplace sign-up address both receive the notice. Had the workspace listed no recipients, the organization's **Email recipients** would have been notified in place of the team.

Priya can wait for 00:00 UTC on the first day of the next month, or raise or remove the limit. She raises it so that testing can continue.